**The code execution container and local files**

The code execution container is where Claude's Python runs when a Messages API request includes the code execution tool. It sits on Anthropic's side, so it does not have files that are still on the developer's machine. Those files must be put into the container before Claude's code can open them. The way to do so is to upload each one with the Files API and place the returned file ID in a `container_upload` block in the message.